**My understanding is that the Capital Group plugin for Claude includes material meant for sharing with clients, and isn't just background reading for me. Have I got that right?**

You have. Capital Group's listing in the Claude Marketplace describes the articles and charts available through the plugin as "client-ready." It names three uses for them: informing your research, your due diligence and your client conversations. An article on fixed income, for example, could support your own analysis and then inform a discussion with a client about the same subject. Access to these articles and charts through Claude requires a Capital Group Capital Ideas Pro account.